One campaign on a bakery owner's account shows thousands of very cheap clicks, and Gus is tempted to call it the winner and move money into it. Nothing on the account records whether those clicks led anywhere.

The ad-manager skill in Anthropic's Small Business plugin warns against judging a campaign that runs with no conversion event, meaning no tracked result. Grading it on clicks, the skill says, produces a confident verdict about nothing, and budget gets moved on that basis. Its bad example:

```
Brand Awareness: 2,400 clicks at USD 0.17. Best performing campaign — scale it.
```

The "good" example gives no verdict, because the campaign was never set up to report results and nobody can say what it produced. It notes that the cheapest clicks usually mean "the cheapest attention." Its first recommendation, which applies to Gus, is to add a conversion event and then give the campaign 30 days.